**Q: Local Code sessions go through our launcher fine, but the ones on an SSH host won't start in Claude Desktop on 3P. Is anything different for remote sessions?**

Yes, there are checks on the SSH host, and they are another reason a session may not start through a corporate launcher, your organization's program for starting Claude Code. Two topics are worth reviewing: the version check on the SSH host, which the launcher has to pass, and the case of a launcher that runs its own copy of Claude Code.

This applies to macOS and Linux hosts, since sessions on a Windows host over SSH start without a launcher. The general causes still apply too: a missing or non-executable launcher file, a badly formatted value, or a Claude Code version that Claude Desktop doesn't accept.